What should happen to a half-finished simulation when Claude declines to continue? A developer at a materials lab faces this question: her research assistant runs hour-long jobs in the background through the Claude Messages API.

Those jobs are async tools, which are slow calls answered later, on models that support them. A `refusal` stop reason ends an async tool loop early, just as `max_tokens` does, so her Python code must plan for that exit. It stops the background work, adds final results that were never sent, and ends each still-running call in `messages` with a block like this:

```python
{
    "type": "tool_result",
    "tool_use_id": tool_use_id,
    "content": "alloy-7: This tool call was stopped before it finished. Its outcome is unknown.",
    "status": "failed",
}
```

Here `tool_use_id` identifies the stopped call. The cleanup sends no request. To send the conversation again later, she saves `messages` right after the calls are ended.